`winget install BurntSushi.ripgrep.MSVC` is the Windows command for installing a system `ripgrep` that Claude Code can use in place of its bundled binary. Run it in PowerShell:

```powershell
winget install BurntSushi.ripgrep.MSVC
```

This step is for cases where the Search tool or `@file` mentions aren't finding files. To finish the switch, set `USE_BUILTIN_RIPGREP` to `0`.